**I assumed revoking a CA on a Claude Enterprise MCP tunnel only matters at the next restart or renewal. Do running installs keep working for a while?**

They don't. As soon as a certificate authority (CA) is revoked on the tunnel, requests fail on every install still using that CA. The failures continue until an Owner adds the CA again or you replace it.

This matters most in the cleanup after correcting a wrong tunnel domain or ID. There, you revoke a CA only on the wrong tunnel, and you first compare CA fingerprints across that tunnel's installs, stopped ones included. If another install there prints your install's fingerprint, the CA stays. That correction procedure covers research preview tunnels only on release 3.0.0 or later.